**Telling a dropped connection from a failing server**

An MCP Inspector load test run with `mcpdo tools/call --load` can end early in two similar-looking ways. When the server repeatedly fails calls over a connection that remains open, the run stops with `consecutive_errors`, matching the CLI. When the connection itself goes away, you still get a summary of the finished work, interrupted calls show up as `errors` with the message `AbortError: load run stopped: <detail>` in `errorMessages`, and your following command revives the connection. That second case is labeled `"stoppedEarly": { "reason": "connection_lost" }`.